**My plan is to mint a JWT by hand, store it in a Secret and let the pod use that for Claude API federation. Anything simpler?**

Let Kubernetes issue it. For Workload Identity Federation, the pod receives its identity JWT from a `projected` volume with a `serviceAccountToken` source:

```yaml
volumes:
  - name: anthropic-token
    projected:
      sources:
        - serviceAccountToken:
            audience: https://api.anthropic.com
            expirationSeconds: 600
            path: token
```

Mount that volume in the container. Kubernetes writes a fresh JWT to the mount path and rotates it before `expirationSeconds` elapses. Choose the audience and lifetime that your federation rule expects, the rule being the Anthropic resource that maps the pod's identity to an Anthropic service account. With the values above, the token carries `aud: ["https://api.anthropic.com"]`, which the rule's `audience` should match.